**Q: I've run plenty of model comparisons where two setups come out even, or the cheap one maxes out the test. What does the eval-audit-and-sweep skill have Claude report in those cases?**

Both cases are to be stated openly in the recommendation. Anthropic's eval-audit-and-sweep skill, from the "Picking the Right Model" workshop, compares cells, each a combination of model, thinking setting and effort level. When two cells are genuinely tied, Claude should say so and name the tiebreaker, which is usually latency or the user's cost sensitivity. When the cheapest model already hits the ceiling, Claude should say that explicitly. The skill calls that result "the most actionable finding a sweep can produce."